Adding something new to a calendar from Claude can mean making an event, making a task, creating an item from natural language, or duplicating an existing item. A separate tool matches each case: `create_event`, `create_task`, `create_natural_language_item` and `duplicate_item`. These four creation tools come from BusyCal, the Claude marketplace plugin that manages calendars, events, tasks and availability through BusyCal on a Mac.